Two kinds of data come out of Diego's warehouse server: live stock counts that change constantly, and a shelf layout that rarely moves. He wants assistants to fetch the counts anew while keeping the layout for a while.

The `ttlMs` field in the Model Context Protocol (MCP), version 2026-07-28, covers both cases. It is a cache hint in milliseconds on results such as `ReadResourceResult`, the result of a `resources/read` request.

- With `ttlMs` of 0, the response SHOULD be considered immediately stale, and the client MAY re-fetch every time the result is needed.
- With a positive `ttlMs`, the client SHOULD consider the result fresh for that many milliseconds after receiving the response.

Diego returns `"ttlMs": 0` for stock counts and `"ttlMs": 60000` for the layout. The layout's one-minute window begins when the client receives the response.